`/ecs/claude-gateway` is the Amazon CloudWatch log group that holds Claude apps gateway's own logs in the example AWS deployment on ECS Fargate. The gateway, a private HTTPS endpoint that carries developers' Claude Code requests to Amazon Bedrock, writes both its audit events and its operational logs to stderr. The `awslogs` log driver picks up that output and delivers it to this group. The EKS version of the deployment differs, because pod logs there don't reach CloudWatch by default.